Server-side logic is the next task for a developer at a property management firm, whose tenant portal is built in WeWeb's no-code editor. He wants to know which kinds of backend workflow he can create through Claude before he plans the work. The WeWeb plugin in the Claude marketplace lists four tools for creating backend workflows, one for each kind named:

- createApiBackendWorkflow (API)
- createEventTriggerBackendWorkflow (event trigger)
- createInternalBackendWorkflow (internal)
- createMiddlewareBackendWorkflow (middleware)

All four names start with "create" and end with "BackendWorkflow", which sets them apart from the plugin's other workflow tools, such as createPageWorkflow and createAppWorkflow. The listing at claude.com/marketplace/plugins/weweb states that WeWeb MCP lets users use all the features of the editor through Claude.